"Give up after a stretch of silence" is the only guard in the test script for a streaming bedtime-story app that uses Claude. One night a case sticks for hours and the guard never triggers.

A hung streaming connection is not necessarily silent. It can emit keepalives indefinitely, and that defeats any timer based on inactivity. An eval runner needs a hard wall-clock ceiling per case: a limit on the total time the case may take, independent of whether the stream looks alive. Only that kind of limit reliably reclaims the worker slot.

The ceiling has a boundary of its own. When it fires, the slot is freed and no further retries start for that case, but the underlying request is not aborted. The timed-out call may keep running in the background. The runner fails the case and records it as a timeout.